**Our admin is asking: when Claude connects to PaperOffice, it just gets my own access rights and nothing more, correct?**

Correct, according to PaperOffice's listing in the Claude marketplace. Claude signs in with OAuth, an authorization standard, and acts only as you, under your existing permissions and your workspace rules. PaperOffice adds a second safeguard at the level of individual tools. Every tool carries one of three labels: read-only, writing, or deleting and sending. Because of those labels, changes can require your confirmation. PaperOffice presents these measures under the phrase "Safe by design."